At a community college's virtual open house, the person running the session may not want guests presenting. The web developer would like a guest who clicks the share button to get a clear explanation of why nothing starts.

The Zoom Video SDK for Web example in the partner-built Zoom plugin, in Anthropic's knowledge-work-plugins repository, makes two permission checks before it calls `startShareScreen`. It reads `getSharePrivilege()` on the media stream and treats a value of 0 as the host having disabled sharing. It then calls `isShareLocked()`, where true means that the host has locked sharing. Either case throws an error with its own message.

```javascript
const privilege = this.stream.getSharePrivilege();
if (privilege === 0) {
  throw new Error('Sharing not allowed - host has disabled it');
}

if (this.stream.isShareLocked()) {
  throw new Error('Sharing is locked by host');
}
```

The developer can catch these errors and show the message to the guest.